**We manage Claude Desktop on 3P config directly as JSON/plist. What does the entry for the remote Microsoft 365 connector look like?**

Add this entry to `managedMcpServers`:

```json
{
  "name": "m365",
  "url": "https://microsoft365.mcp.claude.com/mcp",
  "transport": "http",
  "oauth": {
    "clientId": "DESKTOP_APP_CLIENT_ID",
    "tenantId": "DIRECTORY_TENANT_ID",
    "scope": "api://07c030f6-5743-41b7-ba00-0a6e85f37c17/access_as_user offline_access"
  }
}
```

Set `clientId` to the Application (client) ID of the desktop client app you registered in Entra, and `tenantId` to your Directory (tenant) ID. The GUID inside `scope` identifies Anthropic's connector app. FedRAMP and GovCloud deployments use a different connector URL and a different app ID, both provided by your Anthropic representative. Anthropic must also allowlist your tenant and client IDs before the connector service accepts calls.